**Q: When Claude tries to read a member's mail through the Microsoft 365 connector in Claude Desktop, we get AADSTS53003 (another person saw AADSTS53000). Where do I start?**

Both codes mean a Conditional Access policy requires a compliant or managed device. Either brokered sign-in (the operating system's account picker) was unavailable and sign-in fell back to the browser, or the device fails the policy's grant control. First meet the broker requirements: the broker redirect URIs, **Allow public client flows** set to **Yes**, and Windows devices joined or registered to Entra ID. Macs need device management enrollment, Entra registration, **Intune Company Portal**, and an **Extensible SSO** Redirect profile for the Microsoft Enterprise SSO plug-in. Confirm the device satisfies your grant control (marked compliant, or hybrid joined), then restart Claude Desktop. If the error returns, have the member select **Disconnect**, then **Connect**.